An infrastructure engineer does nearly all her work in a terminal and dislikes opening a browser to examine an MCP server. She has been getting by with a small script of her own and wonders whether the official inspector's rewrite includes anything for the shell.

It includes two things. The Model Context Protocol's Inspector V2 Working Group is building a CLI Inspector, a command-line interface, and a TUI Inspector, a terminal UI. Both share Inspector Core, the common code layer that also serves the Web Inspector. The group's charter sets the end of Q2 as the deadline for merging the CLI and TUI Inspectors to the `v2/main` branch of `modelcontextprotocol/inspector` and having them work end-to-end with Inspector Core. Bob Dickinson owns this work item, listed as in progress. She plans to compare both against her script once they are merged.